The `output_config.format` setting on a Claude API request interacts with prompt caching. This setting carries the schema for JSON outputs, the structured outputs feature that shapes Claude's reply as JSON. Editing it partway through a conversation invalidates any prompt cache for that conversation thread. Adding a field to the schema between the third and fourth turns is one such edit. An application that wants a thread's cache to survive should leave the format the same from turn to turn.